**Test plan for a Compliance API remote session client**

These cases exercise a client of `GET /v1/compliance/apps/sessions/remote` and `GET /v1/compliance/apps/sessions/remote/{session_id}/messages`. The endpoints list and read sessions such as cloud Cowork sessions and Claude Tag sessions from Slack for Claude Enterprise organizations; coverage of some products is in beta. Each case uses a stubbed response.

1. **Two pages.** Return a `next_page` of `page_AAEfMk93cXpYdGxrZXk`, then `null`. The second request must send that token as `page`, and no third request may follow.
2. **Page size.** With `limit` omitted, the client should expect at most 100 sessions in `data`. It must never ask for more than 500.
3. **Order.** Under the default `order_by=created_at`, the first item is the newest. Code that treats it as the oldest fails.
4. **Pending session.** List a session with `status` of `pending` and answer 404 on its messages. The session is still being provisioned and has no transcript yet, so the client must queue it for a later attempt.
5. **Known statuses.** Supply `active`, `paused`, `archived`, and `failed`, and confirm that each is stored. No fixture for a deleted session is needed, since those are never returned.
6. **Unknown values.** Send an unfamiliar `status`, an unfamiliar `product_surface`, a `null` `product_surface`, and an extra field. The client passes the values through and ignores the field.
7. **User filter.** With `user_ids[]` set to IDs from List organization users, the stub returns no agent-owned sessions, because the filter matches the owning user only. A report that counts Claude Tag activity must use a request without `user_ids[]`, or it will miss the agent-owned sessions.